**Q: Quick check: % recovery and CV% count as calculated data in ASM, so they go in `calculated-result`, right?**

Yes. The field classification guide in the instrument-data-to-allotrope skill (Bio-Research plugin, anthropics/knowledge-work-plugins) lists both as calculated or derived data, meaning values computed from raw measurements. In the Allotrope Simple Model (ASM) they are stored in the field `calculated-result`. Six types share that treatment, each shown with an example value: viability % (95.2%), concentration from a standard curve (125 ng/µL), the 260/280 ratio (1.89), relative quantity (2.5x), % recovery (98.7%) and CV% (2.3%). All six use the same field, and the category as a whole sits in `calculated-data-aggregate-document`.